**Q: Web fetch only handles text, HTML and PDF, right? So can I count on the unsupported-type error to keep out everything else?**

Don't use it as a filter. In the Claude API's web fetch tool, `unsupported_content_type` means the content at the URL is of a type the tool doesn't support. Text, HTML and PDF are the supported types, but that list can grow without notice. A format that triggers the error today could go through later.

A fetch can also already return content outside those three types, such as a ZIP file. Treat the error as a report about one failed fetch. It appears in an HTTP 200 response as the `content` of a `web_fetch_tool_result` block:

```json
{
  "type": "web_fetch_tool_result_error",
  "error_code": "unsupported_content_type"
}
```